Read and Send iMessages, an extension in the Claude marketplace for Apple's Messages app on macOS, supports more than sending texts. According to its listing, a user can ask Claude to summarize their recent messages and to help them understand what is most important among them. Both uses rest on the extension's ability to let Claude read messages in the iMessage app.